**Timeline of one turn in `shopping_agent_runtime`**

This sequence follows `ShoppingAgent`, the Messages API runtime for the shopping agent in anthropics/commerce-agents. A model before 5.5 follows a different loop, which `docs/deployment.md` compares under "Earlier models".

**Before any turn.** `ShoppingAgent` builds its static prompt and tool array a single time.

**The turn starts.** The host application passes `messages`, the conversation so far, whose final entry is the user's message. The agent prefetches the profile, cart and memory facts.

**Context is added.** A system message containing the profile, cart, memory facts, page and clock is appended to `messages`.

**The model is called.** The outgoing request carries a cache breakpoint on the newest persisted message (`rolling_conversation_cache`). That breakpoint is placed on the request only. The call sends thinking in `thinking_mode` at `thinking_effort`, and the response is streamed.

**Tools run mid-stream.** Under `eager_tool_dispatch`, a tool call executes as soon as its content block closes, while the model is still writing the remainder of the round. Calls run concurrently through `shopping_agent.executor`, and events are yielded for the host to render.

**Rounds accumulate.** Assistant messages and tool results are appended to `messages` in place, and nothing earlier in the list is edited.

**The limit applies.** After `max_tool_iterations` rounds, the last round has no tools available.

**The turn closes.** The final round is the reply's text, which comes after the components and the chips. The host then stores `messages` as is.